An evaluation end event can arrive in Claude Managed Agents (beta) with no start event to point back to. This happens when a user halts an outcome (a rubric-graded task) before grading began, and the start reference is then an empty string. Python code that indexes earlier events by ID needs a guard, shown here on parsed JSON dicts:

```python
def find_start(end_event, events_by_id):
    start_id = end_event["outcome_evaluation_start_id"]
    return events_by_id.get(start_id) if start_id else None
```

The trigger is `user.interrupt`, and the `span.outcome_evaluation_end` event reports `result: "interrupted"`. While the session is paused at its session budget, such an interrupt is accepted but ignored.